**Q: Where do I check whether my Claude OpenTelemetry destination is actually receiving spans, and what does "No data" mean there?**

Open the OpenTelemetry settings page in the Claude Console and read the **Delivery** column. It reports one of four states for each destination (an endpoint that the Claude API sends spans to):

- **Healthy:** the most recent delivery went through.
- **Failing:** the most recent delivery did not. Hover over the label for the error.
- **No data:** the API has yet to attempt a delivery.
- **Disabled:** no spans go to this destination. Hover over the label for the reason.

So **No data** is not an error report. The column can lag by as much as a minute.